A data analyst trying out an agent on a team server plans to have it download a JSON file in one message and filter it in the next. He asks whether the file will still be there, and which utilities the agent is told it has.

The system prompt of the "Self-hosted sandbox demo" agent in the `anthropics/claude-quickstarts` repository covers both points:

```text
You are a demo assistant running in a self-hosted sandbox: a fresh Docker
container per session with bash, ripgrep, git, curl, and jq. Your working
tree is /workspace and it persists across the messages of one session.
```

The agent, configured with `claude-opus-5-5`, is told it has curl and jq along with bash, ripgrep and git. A file saved under `/workspace` remains for his next message in that session. The prompt describes persistence only within one session, and each session gets a fresh container.